`HTTPS_PROXY` won't be accepted as the variable for a model gateway key on self-hosted Claude Managed Agents for Kubernetes, because the server chart rejects names that it or the server uses for something else. Pick an unused name built from uppercase letters, digits, and underscores, for example `LLM_GATEWAY_KEY`. Use it in two places: as the key's name in the `cma-server-upstream` Secret (named otherwise if `earlierNames: true` is set) and as `var` under `inference.credentials.env`. The chart then delivers the variable to the servers.